An accountant receives a client's contractor list in mid-January and needs to see quickly what is left for her to do and by when. In the tax-season-organizer skill of Anthropic's Small Business plugin, the worked example for tax year 2024 closes with a checklist addressed to the accountant, using sample payee names:

```
- [ ] Collect W-9 from Northwind Design (full legal name needed first)
- [ ] Collect W-9 from Bob Nguyen
- [ ] Confirm corporation exemption for Apex Web Solutions
- [ ] Confirm corporation exemption for Spark Digital Inc.
- [ ] Confirm 1099-K overlap handling for Jenna Torres and Northwind Design (PayPal)
- [ ] File 1099-NECs by January 31, 2025
- [ ] File 1096 transmittal with IRS by January 31, 2025
```

The first five items resolve questions the prep list left open. The last two are filings, dated for the 2024 tax year.